**My response has `diagnostics: null`. Is cache diagnostics broken?**

*I'm new to debugging prompt caching on the Claude API and expected an object there.*

A `null` is a normal result. Cache diagnostics compares your request with a previous one, and the `diagnostics` field on the response `Message` takes one of three values:

- `null`
- `{"cache_miss_reason": null}`, when the comparison had not finished
- `{"cache_miss_reason": {...}}`, when a reason is attached

Three situations produce a plain `null`. The request may have left out the `diagnostics` object. It may have sent `previous_message_id` as `null`, as on a first turn with nothing to compare. Or nothing diverged before the last cache breakpoint. Look at what your request sent to tell these cases apart.